"Which of this agent's actions do we get to review?" asks the operations manager of a furniture-restoration workshop, whose developer is building an assistant that edits quote files, uses an outside courier service and calls the workshop's own pricing function.

Claude Managed Agents answers this tool by tool, through the `permission_policy` setting, which has three types:

- `always_allow`: the tool executes automatically.
- `always_ask`: the session pauses until the client application approves or denies the call.
- `auto`: the server evaluates each call and then runs it, denies it, or pauses for approval.

All three kinds of tool in the workshop's agent are covered: the built-in agent toolset, MCP toolsets (capabilities from connected MCP servers) and custom tools. A custom tool runs in the workshop's application, so the application must act on the outcome itself. The setting looks like this:

```json
"permission_policy": { "type": "always_ask" }
```